# Decision guide: choosing arguments for `anthropic_beta_memory`

`anthropic_beta_memory` is a data source in the public beta Anthropic Terraform provider (`anthropics/anthropic`). It reads a memory, which is a text document at a path inside a memory store. One argument is mandatory: `memory_store_id`, the String ID of the store holding the memory (`memstore_...`). The remaining arguments, `memory_id`, `find_one_by`, `view` and `betas`, are optional and depend on the situation.

**The memory's ID is known.** Set `memory_id` to it.

**The search should cover one part of the store.** Use `path_prefix` inside `find_one_by`. Only memories whose path begins with the prefix are returned. End the prefix with `/`, which is required, and remember that matching works on whole segments: `/notes/` picks up `/notes/todo.md` and leaves out `/notes-archive/todo.md`. Keep secrets and personally identifiable information out of the prefix, because it appears in request URLs.

**The search should cover everything.** Omit `path_prefix`, and the whole store is listed.

**Only the first level below the prefix matters.** Set the Number field `depth` in `find_one_by` to `1`. Direct children are listed and anything deeper is grouped into `memory_prefix` items. For all levels, keep the default `0`, which lists every memory below the prefix.

**An extra beta header value is needed.** Add it to `betas`, a List of String. These values are sent in the `anthropic-beta` header in addition to the provider's own `betas`. The value `agent-memory-2026-07-22` needs no entry, since the data source always sends it.